Pitching a new client or presenting a new investment strategy calls for a professional proposal that sets out how the firm invests, what allocation it suggests, what results the prospect can expect and what the fees are. Anthropic publishes a skill for drafting that document in its GitHub repository anthropics/financial-services. It belongs to the meeting-prep-agent plugin and is named `investment-proposal`.